Marisol inherited a codebase where the Zoom meeting logic is written with callback functions. The team wants to move the meeting into a panel of their app, and she is estimating how much of the calling code and event wiring has to change.

The Zoom Meeting SDK for Web has two modes with different programming styles, as compared in the Component View skill of the partner-built Zoom plugin for Claude (anthropics/knowledge-work-plugins). Client View, the full-page mode, uses callbacks and listens for events with `inMeetingServiceListener()`. Component View, the embeddable mode, uses a Promise-based API and manages events with `on()` and `off()`.

The move means replacing callbacks with async/await and replacing each listener with a subscription:

```javascript
await client.startVideo();

// Subscribe
client.on('event-name', callback);

// Unsubscribe
client.off('event-name', callback);
```

The `client` here is the instance created by `ZoomMtgEmbedded.createClient()`.